**Q: Limble MCP setup for Claude for Manufacturing: who makes the key, and where do the credentials go?**

The plugin's `custom-connector` skill describes it this way. A Limble Super User generates an API key at Settings → Configuration → API Keys, and the secret is shown once. The client ID and secret are sent as the `Limble-Client-ID` and `Limble-Client-Secret` headers. They are set as `LIMBLE_CLIENT_ID` and `LIMBLE_CLIENT_SECRET` in the environment the connector runs in. The values should not be pasted into the chat, because the skill never accepts a credential in conversation.